**Q: I use Claude on my laptop and my phone, and I can never tell which model is answering me. Where does it say, and can I change it?**

The position depends on the platform, which may be why you're missing it. In Claude on the web and in Claude Desktop, the model you're chatting with is displayed below the text input where you type. In the Claude mobile apps, it appears at the top of the screen.

To change it, click the name of the model you're using. That opens the model selector, where you can switch to another available model. On your laptop, look under the text input; on your phone, look at the top.